Rosalind administers a media company's Google Cloud project, and she wants one region to use a different storage bucket. Her worry is that a single change might reset the settings of every other region.

The Claude API's beta Organization endpoints cover this with Update Google-Managed Project Data Controls. These controls concern the encryption keys and storage buckets that a Google Cloud project uses for Claude on Google Cloud's Agent Platform. The call is:

```
POST /v1/organizations/providers/google/projects/{project_number}/data_controls
```

With it, Rosalind can switch a control on or off, or change which key or bucket is set for a region. The update is partial. Any control or region missing from her request keeps its current setting, so she only needs to send the region she is changing, and the others are left alone.